Customers of a plant nursery ask its Claude API assistant whether dwarf lemon trees are available, but the inventory function goes unused. The only text attached to it is "Inventory lookup."

That text is the tool's `description`, and Anthropic's guidance says Claude relies heavily on descriptions to understand two things: when to use a tool and how to use it. A detailed one covers both, and each input property gets a description as well:

```json
{
  "name": "check_plant_stock",
  "description": "Returns the quantity in stock for one plant. Call this when the user asks whether a plant is available to buy.",
  "input_schema": {
    "type": "object",
    "properties": {
      "plant_name": {
        "type": "string",
        "description": "Common name, e.g., dwarf lemon tree"
      }
    },
    "required": ["plant_name"]
  }
}
```

The "Call this when" sentence is a trigger condition. On recent Opus models, which reach for tools more conservatively, such conditions measurably raise the rate at which a tool is called when it should be.